Two services at a ticketing company draft event blurbs with non-streaming Claude calls, one in C# and one in Ruby. During an incident in which every backup model failed, the C# service threw an exception while the Ruby service quietly returned a declined response.

Both use the beta client-side refusal fallback middleware, and both move to the next fallback entry when a retry returns an error. They part at the end of the list. C#'s `BetaRefusalFallbackHandler` raises the last entry's error. Ruby's `Anthropic::BetaRefusalFallbackMiddleware` returns the refusal if the last entry fails, so Ruby code should check for `stop_reason: "refusal"`, and C# code should catch the exception.

C# adds one resend. After a 400 error, a retry that had a credit token from the refusal and entry fields other than `model` is first sent once more without the token.